**Why a handoff between agents seems to be logged twice**

Counting messages between agents for a weekly chart, Obinna finds two similar-looking event types in a Claude Managed Agents session and cannot tell whether they mean the same thing.

They describe the two ends of an agent-to-agent message. `agent.thread_message_sent` is an observability event, emitted to the sender's output stream when the message is sent. `agent.thread_message_received` is the delivery event, written to the target thread's input stream when the message arrives. Each carries a `content` array of text, image, document or redacted blocks; a redacted block is a placeholder for content withheld by Anthropic model policy.

To count what was sent, he filters the Claude API's beta List Events endpoint to one type:

```
GET /v1/sessions/{session_id}/events?types[]=agent.thread_message_sent
```

To look at delivery, he uses `types[]=agent.thread_message_received` instead.